To have a Claude Managed Agents deployment check out one specific commit of a GitHub repository, a Terraform configuration supplies that commit's full SHA as a string. In the Anthropic Terraform provider, a deployment is a configured instance of an agent, declared with `anthropic_beta_deployment`. The value goes in `sha`, the single, optional attribute of `resources.github_repository.checkout.commit`. Without a `checkout` setting, the repository's default branch is used.

```terraform
commit = { sha = "<full commit SHA>" }
```